# The Launch Claude Tag step

The **Launch Claude Tag** step is the point in setup at which Claude Tag is turned on for Slack. Until it finishes, the product is off. An administrator who mentions `@Claude` midway through setup receives a notice beginning "Claude isn't on in this channel yet." The remedy is to complete setup and mention `@Claude` again. This notice is specific to the period before launch; a channel that is turned off afterward gets a different one.

Billing determines what the step shows. The expected control is a spend limit picker. An organization that pays by card in US dollars and has no credits loaded is shown a **Buy usage credits** step instead. It can load credits, or select **Skip** to continue without them, but nothing runs in channels until the balance is funded. Invoiced organizations, and those that bill in other currencies, see the spend limit picker whatever their balance.

Two error messages can follow the launch click, and they describe different states.

"Couldn't turn on personal connectors in channels. Try again." means that launch did not finish. The administrator clicks **Launch Claude Tag** again.

"Couldn't add Claude to some channels. Add Claude from Slack instead." means that Claude Tag is on, but Claude did not join all the channels chosen on the step. The remaining work happens in Slack, where this command is run in each channel that Claude is missing from:

```
/invite @Claude
```